AskUserQuestion is the tool that Anthropic's cowork-plugin-customizer skill has Claude use to ask the user for values while customizing a plugin for an organization. According to the skill, every AskUserQuestion prompt already comes with a Skip button and a free-text input box for custom answers. For that reason the skill tells Claude not to list `None` or `Other` among the options it offers. The skill is in the knowledge-work-plugins repository on GitHub.